**A cautious path to Claude's merged chat and Cowork experience**

Two to four weeks of watching usage and collecting feedback is the suggested gap between a first group and wider waves of Enterprise members. That first group is either a sandbox organization or a pilot defined by a role, and it comes after the security review is finished. Network egress, connector, sharing, and Computer access settings should all be checked ahead of activation. This sequence is the recommended way to introduce the new unified Claude experience, labeled Chat and Cowork unified in admin settings.